**Handover memo: standing duties for the owner of a Sign in with Claude integration**

You're taking over our Sign in with Claude code. The service is in beta, so endpoints, parameters and behavior can change. Four responsibilities come with it.

**Keep a second login on every account.** People can lose access through Claude. Anyone who deletes their Claude account can't sign in with Claude afterward, and Anthropic won't tell our app that it happened. What becomes of their account in our product is up to us. Certain people in Claude Enterprise organizations also can't sign in with Claude, including some who signed up through it earlier.

**Honor Section 2 of Anthropic's Linked Identity Terms.** We maintain a privacy policy that covers Sign-In Data, such as name and email address. The user sees that policy and our own terms before we create their account. We delete Sign-In Data within 30 days after their account with us closes or at their request, except where law requires keeping it.

**Protect the email comparison from tidy-ups.** To decide whether a new user's `email` claim matches an existing account, our code lowercases just A to Z in both addresses and then demands that the entire addresses be identical. Reject any change that swaps in a built-in case function, which might modify other letters, or that strips dots or the part after a `+`.

**Be wary of automatic linking.** A proposal to upsert on the address, or to switch on an authentication library's link-by-email behavior, passes only if it satisfies every rule in Step 5, the step that creates or links the user's account. That includes the comparison above.